A revenue operations specialist asked her company's AI agent to add a new sales contact, and it created a marketing lead instead. The agent connects to three business platforms and holds every tool for all of them. Anthropic uses nearly this case in its January 23, 2026 article "Building multi-agent systems: When and how to use them."

The example is an integration across CRM, marketing automation and messaging platforms, each with 10-15 relevant API endpoints. A single agent holding 40+ tools often struggles to select correctly and confuses similar operations across the platforms. Anthropic says that splitting it into specialized agents, each with a focused toolset and a tailored prompt, resolves the selection errors. In practice the CRM agent holds only CRM tools and the marketing agent only marketing tools, while an orchestrator sends each request to the appropriate specialist.